A marina's berth-reservation service has a client ID copied from the Claude Console and a back end ready to authenticate, yet no boat owner can log in with a Claude account. The developer assumed that creating the OAuth app finished the job.

For Sign in with Claude, which is in beta, three stages follow the Console setup. First, write the code that sends users to Claude and signs them in. That code can run from the app or website, or from a connector, and the connector sign-up flow builds on the app or website steps. The marina should therefore learn the website flow first, even if a connector is planned. Second, test the sign-in with test users, the only people a new app admits. Third, publish the app for Anthropic's review so that any Claude user can sign in.